A packet of unreadable bytes was the first thing that a greenhouse-automation company's homemade trace endpoint logged from Claude. The endpoint rejected it with a `415`, and a moment later the same data arrived in a form that it could parse.

This is the compression fallback in the Claude API's OpenTelemetry export. When the API delivers spans to a destination (a registered OTLP/HTTP endpoint), it compresses the request with gzip and sets this header:

```
Content-Encoding: gzip
```

If the endpoint answers a compressed request with `400`, `406`, `415`, or `422`, the API sends the same spans again right away without compression. Afterward it usually leaves that destination's requests uncompressed for about a day. The resend counts toward the 10-second total that each delivery is allowed. Adding gzip decoding to the endpoint removes the cause of this rejection.